Years of patched-on reminders fill the prompt of a gym's class-booking agent, all composed for older Claude models, while its waitlist tool is described in just four words. The developer has since moved to a newer model on the Claude API and wants members to see replies start sooner.

The `prompt-audit` subcommand of the `claude-api` skill is meant for this material: instructions, skills and tool descriptions written for older models. Running it yields a diff to review.

That diff does not always shrink the prompt. `prompt-audit` can lengthen the description of an under-described tool, and the waitlist tool is a likely candidate. Since uncached input tokens add to time to first token, the developer has to time the diff like any other latency change and check it on the eval. It edits `system` or `tools`, so it should ship between conversations.